Seven channels returned against a page size of 20 does not prove that a listing is finished, and neither does an empty page. In the Claude Tag API (beta, offered to Claude Enterprise organizations only), pages of Slack channels can be shorter than `limit` while further pages are still waiting. A loop should test the pagination cursor instead of the page length, and keep requesting until `next_page` comes back as `null`.